**Could someone paste one fully filled-in results line for eval hill-climbing? I learn faster from a sample.**

Here is a complete row of `results.jsonl`, the per-round results file used when hill-climbing a Claude-powered app against an eval. On disk it occupies a single line:

```json
{"prompt_id": "case_17", "rep": 0, "prompt": "...full prompt text...", "tags": ["topic-a", "hard"], "grade": {"pass": 1, "quality": 7.2, "verbosity": 3.0}, "explanation": {"quality": "Cites two sources; balanced."}, "model": "claude-opus-5-6", "latency_s": 12.4, "tool_calls": 2, "web_searches": 1, "usage": {"input_tokens": 1200, "output_tokens": 480}}
```

`prompt_id` and `rep` say which case and repetition the row describes. `grade` maps metric ids to scores, and `explanation` carries the judge's reasoning. `model` is the value returned in the response, here `claude-opus-5-6`, and `usage` holds the token counts. The row has no cost field, because `cost_usd` is derived later from `model` and `usage`.